`list(bundle_id, **params)` exists on three beta sub-resources of a Claude Tag bundle in the Anthropic Python SDK: `credentials`, `domains` and `targets`. It sends GET to the collection path, meaning the path without an item ID, such as /v1/organizations/claude_tag/bundles/{bundle_id}/credentials. The result is cursor-paginated and typed by item: `SyncPageCursor[BetaClaudeTagBundleCredential]`, `SyncPageCursor[BetaClaudeTagBundleDomain]` or `SyncPageCursor[BetaClaudeTagBundleTarget]`. With `client` as an SDK client:

```python
bundles = client.beta.organization.claude_tag.bundles

credential_page = bundles.credentials.list(bundle_id)
domain_page = bundles.domains.list(bundle_id)
target_page = bundles.targets.list(bundle_id)
```